AI Fluency for Scientists (beta), a course on Claude Academy, sets three learning outcomes. First, learners become able to get help analyzing sensitive data without sharing the data itself. Second, they learn to ask for answers they can check, meaning answers that show the code, the assumptions and the sources. Third, they learn to hand off a whole workflow to an AI and test whether the result can be trusted. The course is written for working life scientists.